Dana writes Swift and wants a library for assembling raw requests to Anthropic's Messages API herself. She finds Anthropic's `ClaudeForFoundationModels` repository, adds it, and looks in vain for a client object that sends such requests.

The package was not built for that job. Claude for Foundation Models is not a general-purpose Anthropic Messages API client. It makes Claude available as a provider for Apple's Foundation Models framework by conforming to the `LanguageModel` protocol, and it adds the types that configure that provider: `ClaudeLanguageModel`, `ClaudeModel`, `AuthMode` and `ClaudeServerTool`. Requests go through Apple's session:

```swift
let session = LanguageModelSession(model: model)
let response = try await session.respond(to: "Plan a 4-day trip to Buenos Aires.")
```

Here `model` is a `ClaudeLanguageModel`. The package fits Dana's project if she is willing to work through `LanguageModelSession`. It is in beta and requires iOS, macOS, visionOS or watchOS 27 and Xcode 27.